**Breakage in configurations that never name the resource**

A Terraform configuration can fail after a provider upgrade even though it contains no reference to the changed resource. The path runs through state: root outputs read the values stored there, and `terraform_remote_state` consumers sit behind those outputs. Renaming an attribute or changing its type therefore carries through to them. This indirect effect is among the state-related breaking changes noted in REVIEW.md, the review instructions for the Anthropic Terraform provider.